Pressing `Ctrl+\` on Windows or `Cmd+\` on macOS in Claude Desktop's Code tab closes whichever part of the workspace has focus. Dragging an edge changes a part's size, while dragging its tab or top handle moves it. These parts show the chat, diff, browser, terminal, file, plan, tasks, or subagent, and on macOS the iOS Simulator too. They are called panes, and their free layout needs Claude Desktop v1.2581.0 or later.